A car-pooling app adds a one-time value to each Claude login request. The developer fills it with a long serialized record of the user's cart and page history, and never looks at it again.

Both habits need fixing. The parameter in question is `nonce`, which is recommended, though not required, in authorization requests for signing in with Claude (beta). It should be a random value, and it can't exceed 512 characters. `auth.claude.com` returns it inside the ID token, the token that identifies the person. An app that sends a `nonce` must check it:

```python
import secrets

nonce = secrets.token_urlsafe(32)  # send in the authorization request
# later, with the claims of the verified ID token:
if claims["nonce"] != nonce:
    raise ValueError("nonce mismatch")
```

This Python sketch assumes that the app stores the value between the two steps.